The closing offer of canva-creator, a skill in Anthropic's small-business plugin, gives one line on what the campaign now contains and then the single most relevant next step with its trigger phrase. Usually that is "is my marketing working?" (`growth-pulse`) once posts start going out. Up to two more may follow: "make the content" (`social-content-engine`) for the standing calendar, or "my ads" (`ad-manager`). The maximum is three, and anything the owner declined in that session is never offered again.